# Questions and answers: what each kind of `managedMcpServers` entry can do

In Claude Desktop on 3P, an entry's `transport` says how the app connects: HTTP, legacy SSE, a local command (`stdio`), or `policy-only`.

**What does a `policy-only` entry connect to?**
Nothing. It sets the tool policy of a server supplied by a plugin, and the in-app configuration window labels it **Tool permissions only (plugin server)**. It works only when `name` equals the name the plugin declares. For that server it overrides `orgPluginSettings`, and omitting `toolPolicy` leaves the server without restrictions.

**Does `allow` on such an entry silence prompts everywhere?**
No. On a plugin server that Claude Code runs, it removes the prompt in the Claude tab in Manual mode and nowhere else. Its further limits are the ones given for `permission` in `orgPluginSettings`.

**Which settings can vary by operating system?**
That depends on the entry. Inside `platformOverrides`, local `stdio` entries may repeat `command`, `args`, `env`, `envHelper` and `envHelperArgs`. Remote and web search entries may repeat `headersHelper` and `headersHelperArgs`, with `headersHelper` set there only if the entry also has it.

**Can a server take over Claude's web fetch?**
Yes, remote and `stdio` entries can. Setting `replacesBuiltinTools.WebFetch` to the name of a tool that returns page text sends every fetch to that tool, with the address in its `url` argument. Without it, Claude Desktop fetches pages itself.

**What can go wrong with that replacement?**
Setting it on more than one server turns web fetch off, and fetch stops for a person who has been given the server but turned it off. The server's reach is its own decision, outside the limits of `allowedEgressHosts` and the sandbox.